**`finalText()` and delta events under the `resumption-2026-10-08` beta**

`finalText()` on a `MessageStream` in the Anthropic TypeScript SDK resolves with the last message's text, and it treats cut-off content blocks specially on beta streams with `resumption` enabled and the `resumption-2026-10-08` beta. It leaves out the text of a block that was cut off, and it rejects if there is no other text. The response that resumes the turn repeats the block. For that repeated output, the `text`, `thinking`, `inputJson` and `citation` events do not fire, but their snapshots include it.

```ts
try {
  console.log(await stream.finalText());
} catch (error) {
  console.error(error); // rejects when no other text exists
}
```